**Does MindMeister's MCP server treat images and attachments the same way?**

Not quite. The MindMeister MCP server, the connection between a MindMeister workspace and an AI assistant, has separate tool groups for the two. Attachments have three tools and images have four:

```
mm_attachments_upload
mm_attachments_list
mm_attachments_delete

mm_images_upload
mm_images_list
mm_images_update
mm_images_delete
```

Each group has upload, list and delete tools. The difference is `mm_images_update`: images have an update tool, while the tool list MindMeister publishes on the Claude marketplace shows no update tool for attachments.